From October through January the default mode is `both`, meaning the quarterly estimate and the 1099 preparation together; in the remaining months it is `quarterly`. An owner overrides that date-based inference with `--mode`, whose third value is `1099`, and picks a year other than the current one with `--year`.

```
/tax-prep --mode both
```

These two arguments belong to the tax-prep skill in Anthropic's small-business plugin.